The `chat_cowork_unified` product value identifies Chat and Cowork unified, which brings Cowork's features into claude.ai chat. The Claude Enterprise Analytics API reports most activity in that experience under this value, not under `chat` or `cowork`. In user activity, and in skill, connector, and plugin usage, the numbers sit in the `chat_cowork_unified_metrics` object. Deployments that do not offer Chat and Cowork unified get responses with its fields left out.